**I want to log how many web lookups my managed agent makes and how long the file it writes is. Can I get that from the event stream?**

Yes. In a Claude Managed Agents (beta) event stream, each tool call arrives as an `agent.tool_use` event. `ev.name` identifies the tool, such as `web_search`, `web_fetch` or `write`, and `ev.input` holds its arguments. For a `write` call, `ev.input["file_path"]` is the file written and `ev.input["content"]` is its content. This Python example counts lookups and tracks the size of `brief.md`; `client` is `anthropic.Anthropic()` and `session` is your session:

```python
BETAS = ["managed-agents-2026-04-01"]
n_search, last_len = 0, 0

with client.beta.sessions.events.stream(session.id, betas=BETAS) as stream:
    for ev in stream:
        if ev.type == "agent.tool_use":
            if ev.name in ("web_search", "web_fetch"):
                n_search += 1
            if ev.name == "write" and ev.input["file_path"].endswith("brief.md"):
                last_len = len(ev.input["content"])
```